**Webhook event delivery in the MCP Events Extension**

Webhook delivery is one of three delivery modes, with poll and push, in SEP-3415, the Model Context Protocol Events Extension proposal (created 2026-10-05, status Final). After a client registers an `https` callback URL through `events/subscribe`, the MCP server POSTs each event to that URL as it occurs. The request uses `Content-Type: application/json`, and its body carries `eventId`, `name`, `timestamp`, `data` and `cursor`:

```json
{
  "eventId": "evt_789",
  "name": "incident.created",
  "timestamp": "2026-02-19T16:00:00Z",
  "data": {
    "incidentId": "INC-1234",
    "title": "Database connection pool exhausted",
    "severity": "P1"
  },
  "cursor": "cursor_xyz"
}
```